**I'm trying self-hosted Claude Managed Agents with Docker Compose. Do I have to stand up a secret manager before agents can use vault credentials?**

No. `secret_store.type`, the setting that selects an external secret manager, has no default. While it is unset, the server keeps vault credentials in its own database.

When you want them held outside the database, set it to one of four values:

- `aws_secrets_manager`
- `gcp_secret_manager`
- `azure_key_vault`
- `hashicorp_vault`

Choosing a type makes `secret_store.prefix` required too. That prefix starts the name of every secret the server creates. Each store also has a required setting of its own, such as the AWS Region or Vault's address. With Compose, these settings go in `compose.config.yaml`, and you apply them with `docker compose restart cma-server`.